**Preventing a new policy file from restarting Approvals**

A policy file that lands on a default branch usually turns on Claude Approvals, the GitHub check showing who still has to approve, and it can start billing. An organization that wants Approvals to remain off even after such a merge turns it off for the whole Claude organization. An Owner, or someone with the Claude Ship Admin permission, does this by clicking **Block globally** at claude.ai/admin-settings/claude-ship.